Rate limits and billing are both affected when a Claude Messages API request crosses its compaction trigger, because generating the summary is one more sampling step on top of the reply. This applies to threshold compaction, the `compact-2026-01-12` beta that condenses older context automatically. To see what each step used, read `usage.iterations`: an entry of type `compaction` comes first, the main entry of type `message` follows, and both report their own input and output token counts.